**Q: What is Asana actually designing for when people and AI agents share a team?**

Chief Product Officer Arnab Bose named three things in Anthropic's September 29, 2026 article on how Asana builds human-agent teams with Claude. His premise was that "today every team is part human, part agent." The first design goal is one shared context that both humans and agents can work from. The second is a distinct identity for every agent, so that its contributions and access can be audited. The third, in his words, is "a durable record of what agents can learn so the team's knowledge compounds instead of evaporating."